**Writable or read-only server lists in the terminal Inspector**

A server list that can be written to, and that starts out empty when the file doesn't exist yet, comes from `--catalog` in the MCP Inspector TUI, the Inspector's terminal client. A session that only reads the file, and fails with an error if it isn't there, comes from `--config`.

```bash
mcp-inspector --tui --catalog mcp.json   # writable catalog, seeded empty if missing
mcp-inspector --tui --config mcp.json    # read-only session, errors if absent
```

Leaving out both flags, with no ad-hoc server named either, falls back to `~/.mcp-inspector/mcp.json`, the default catalog, which is writable.